# Tasks that cross from the web to the desktop

Consider the instruction "Copy the heading on example.com into the open text editor." Its first half lives on a webpage and its second half in a desktop application. With the beta toolsets in Anthropic's Python and TypeScript SDKs, a single request can serve both: the developer builds one browser toolset instance and one computer toolset instance, then gives the pair to the tool runner, the SDK helper that runs the agentic loop. Python writes `tools=[browser, desktop]` and TypeScript writes `tools: [browser, desktop]`.

The two instances are configured separately. With `MyBrowser` and `MyDesktop` standing for the developer's driver classes, a Python program opens them like this:

```python
with (
    MyBrowser(backend, url_policy=url_policy) as browser,
    MyDesktop(display, confirm=confirm) as desktop,
):
    ...
```

Here the browser receives a URL policy and the desktop receives a `confirm` callable. A URL policy couldn't go to the desktop, because the computer class takes only three options: `configs` for the enabled members (its individual tools), `confirm` for approving or refusing each call, and `tool_configs` (`toolConfigs` in TypeScript) for fields on the `tools` entry. The browser class takes those three as well.

The instances also fail separately. When a call fails, the runner skips the remaining calls to that toolset in that turn and no others, so a desktop error leaves the turn's browser calls in place.

Both instances need cleanup at the end. The single `with` block above handles it in Python. TypeScript does it explicitly, placing `await Promise.all([browser.close(), desktop.close()])` in a `finally` block.